**Q: Our #support Slack channel uses Claude Tag constantly, but analytics says $0.00 billed. Bug?**

Probably not. Check whether a promotional credit is covering that usage. On the Claude Tag analytics page (`claude.ai/analytics/claude-tag`), when the period you pick falls within the current month, the **Spend by channel** table has two columns: **Billed** and **List price**. Usage covered by a promotional credit appears as $0.00 under **Billed** and at its list price under **List price**.

If #support shows $0.00 in the first column and a positive amount in the second, Claude's work there is being recorded and the credit is covering it. To see both columns side by side, choose a period inside the current month.